**One countdown across several requests**

A user asks for a repository audit, and the response from a supported model such as `claude-sonnet-5-6` ends with `stop_reason: "tool_use"`. The client runs the tool and sends the history back with the result added. More rounds may follow before a response ends with `stop_reason: "end_turn"`. The advisory token countdown does not restart between these requests, because together they form a single agentic turn, also called an agentic loop. That turn is the scope of `task_budget` in `output_config`, a Claude API beta enabled by `task-budgets-2026-03-13`.